A developer maintains an internal catalog of the Claude features behind a furniture store's product-description generator. She is adding a setting that makes replies faster and cheaper, and the catalog has blank fields for endpoint and data handling status.

The setting is effort, the parameter that controls how many tokens Claude spends on a response. It is eligible for zero data retention, with restrictions that apply to Covered Models, and it is also HIPAA eligible. The applicable endpoint is `/v1/messages` with `effort`, meaning a Messages API request like this one in the Python SDK:

```python
client = anthropic.Anthropic()

response = client.messages.create(
    model="claude-opus-5-6",
    max_tokens=4096,
    messages=[{"role": "user", "content": "Describe an oak bookshelf."}],
    output_config={"effort": "low"},
)
```

Her catalog entry should carry the Covered Models condition next to the zero data retention status, since that eligibility comes with the restriction.